**A settings change that can restrict sign-in on a live app**

Sign-in on a live Claude Console OAuth app can become limited to test users when a review starts, and one step in setting up the beta Claude sign-up for a connector can trigger that review. The step is skippable when the app already has a registered address that leads to the developer's authorization server. Otherwise, the developer opens **Settings**, enters the address, and clicks **Save changes**. That address is the app's redirect URI.